The inner TLS handshake of an Anthropic MCP tunnel needs a CA (certificate authority) registered on the tunnel and an unexpired server certificate whose subject alternative name is `*.<tunnel-domain>`. If the server certificate is expired or names the wrong domain, regenerate it using the right `TUNNEL_DOMAIN`; the message is `tls handshake failed ... bad certificate`. If the CA was never registered or has been revoked, upload `data/ca.crt` again in the Claude Console; that case reads `tls handshake failed ... unknown certificate authority`.